**I hop between repos inside one Claude Code session using `/cd`. Each repo's settings turn on different plugins. Do those kick in when I move, or do I have to reload?**

On Claude Code v2.1.246 or later, they kick in with the move. When `/cd` takes the session to a new directory, Claude Code applies the plugins enabled by that directory's settings. The exception is any plugin that needs an install, which the move doesn't apply.

Be aware that this path has no full re-read warning. A `/reload-plugins` run pauses and warns you when it would make the conversation be reprocessed instead of read from the prompt cache, but with `/cd` the plugin change is simply part of moving the session.